**Q: I'm new to this app and my laptop is filling up. Is there somewhere I can see how much room Claude is taking?**

Yes. Claude Desktop on third-party (3P) has a **Storage** window that shows how much disk space Claude uses on the device. You can open it in two ways:

1. Go to **Settings > Desktop app** and click **Manage** next to **Storage**.
2. Enter `/storage` in the message box in the Claude or Code tab.

The window requires Claude Desktop 3.6556.1 or later, so check your version if you can't find it. From the window, you can also free up space that your own sessions use, except for pinned sessions. Those deletions can't be undone.